# Test plan: thinking and effort combinations that must fail

Our gateway forwards Claude Messages API requests to four models. These test cases confirm that its validator predicts the API's 400 errors. Effort is the `output_config.effort` level; a per-message change is an `output_config` attached mid-conversation, which switches the level and keeps the prompt cache (on supported platforms for Claude Opus 5 and Claude Haiku 5.5).

| Model | Thinking type | Effort situation | Expected |
| --- | --- | --- | --- |
| Claude Opus 5.5 | `"disabled"` | any level | 400 |
| Claude Sonnet 5.6 | `"disabled"` | any level | 400 |
| Claude Sonnet 5.6 | `"between_tools"` | any level | 400 |
| Claude Opus 5 | `"disabled"` | `xhigh` or `max` | 400 |
| Claude Opus 5 | `"disabled"` | per-message change | 400 |
| Claude Haiku 5.5 | `"disabled"` | per-message change to a different level | 400 |

**Messages that the validator should return**

- For Claude Opus 5.5: adaptive thinking always runs and cannot be turned off. Control the amount of reasoning and the cost with effort, and at `xhigh` or `max` set a large `max_tokens`, because that hard limit covers thinking plus response text.
- For Claude Sonnet 5.6: adaptive thinking is always on, and effort is the main control over thinking and cost. Callers who ran an earlier model with thinking off should delete the `thinking` field and begin at `low`.
- For Claude Opus 5: omit `thinking` (`Thinking` in C# and Go) or send `thinking: {"type": "adaptive"}`.
- For Claude Haiku 5.5: effort can vary from turn to turn only under adaptive thinking.

Each failing case gets a matching passing case, in which the same request is sent with the `thinking` field removed.